**Q: We install bubblewrap and socat in nonstandard directories on our Linux machines. How do I tell Claude Code's sandbox where they are?**

Use the two managed settings that arrived in Claude Code 2.1.133 on May 7, 2026. `sandbox.bwrapPath` specifies a custom location for the bubblewrap binary, and `sandbox.socatPath` does the same for the socat binary. Both apply to Linux and WSL. They were introduced as managed settings, so set them in your managed settings configuration. Check `claude --version` on the machines first, since versions before 2.1.133 don't have either key.